**Q: What happens to someone's MCP event subscription if they're removed from the Slack channel it watches? And can the agent act on events it already received?**

SEP-3415, the Model Context Protocol (MCP) Events Extension (created 2026-10-05, status Final), checks authorization at three points. At subscribe time, when the caller is authenticated, the server MUST verify permission, and `Forbidden` is the error for a failed check. At delivery time, the server SHOULD periodically re-verify, and a `terminated` signal ends the subscription when access is lost, as in your Slack case.

At action time, receiving an event grants no privilege. Whatever the agent does in response, such as calling a tool, goes through normal MCP authorization.